A game studio generates character dialogue with Claude on Amazon Bedrock. Its developer copied Anthropic's published shutdown dates into the team calendar and is puzzled that a model's status on Bedrock doesn't match.

The mismatch is expected. Amazon Bedrock and Claude Models on Google Cloud (Google managed) are partner-operated platforms, and they set their own retirement schedules. A Claude model's lifecycle status (Active, Legacy, Deprecated or Retired) and its dates can differ there from those on Anthropic's model deprecations page, which covers Anthropic-operated platforms.

The studio should fill its calendar from the model table for the platform it uses. Amazon Bedrock has two, one for `bedrock-mantle` and one for `bedrock-runtime`. Teams on Google Cloud need to check which offering they have: the Google managed one has its own table, while the Anthropic managed one follows Anthropic's dates.